Reading live data from the web takes two settings in Claude Managed Agents (beta) when environment networking is `limited`. On the agent, the web tools `web_search` and `web_fetch` must be switched on. On the environment, each site the job reads must be named, since those tools reach no other host and come back with no page or search result if nothing is named. That list is `allowed_hosts`, and adding a host opens it to the sandbox as well. The agent side in TypeScript:

```typescript
tools: [
  {
    type: "agent_toolset_20260401",
    default_config: { enabled: true, permission_policy: { type: "auto" } },
    configs: [
      { name: "web_fetch", enabled: true },
      { name: "web_search", enabled: true },
    ],
  },
],
```